# Troubleshooting: a headersHelper script in Claude Code sees an empty token variable

**Symptom.** A `headersHelper`, the shell command Claude Code runs to produce headers for an MCP server, works in your terminal. Under Claude Code, it finds `MY_REGISTRY_TOKEN` unset.

**Cause.** A helper supplied by a repository or plugin is a command you didn't write, so Claude Code runs it without the credential variables from your environment, such as `ANTHROPIC_API_KEY`.

**Check where the server is configured.**

- Credentials are removed for a server in a project `.mcp.json` or in a plugin, and for an inline server in an agent file from your project or from an `--add-dir` directory.
- Credentials are kept for a server at user or local scope, in managed MCP, from a claude.ai connector, or supplied by the SDK or `--mcp-config`. They are also kept for an inline server in an agent file from `~/.claude/agents/`, from managed settings, or passed with `--agents`.

**Check the variable's name.** Every variable whose name looks like a credential is dropped, for example a name containing `TOKEN`, `SECRET`, `PASSWORD`, `KEY` or `AUTH` in either letter case. Git's `GIT_CONFIG_KEY_<n>` variables are the exception. A fixed list of credential variables that don't match the pattern, such as `ANTHROPIC_CUSTOM_HEADERS`, is removed too.

**Fix.** Change the script to read its credential from a file or a credential store.

**Related symptom.** The helper receives the server's address in `CLAUDE_CODE_MCP_SERVER_URL`. When removal applies and the server's `url` carries the live value of one of these variables, such as `MY_REGISTRY_TOKEN`, that part of the address arrives as `REDACTED`.